**Code review: an alert filter for MCP tunnel activities**

A pull request adds a Python constant that names the Compliance API activities a Claude Enterprise organization alerts on for its MCP tunnel. Its description says that the filter replaces the team's recurring check of certificate authorities (CAs).

```python
ALERT_ON = {
    "tunnel_certificate_added",
    "tunnel_token_minted",
}
```

**Comment 1: revocations are missing.** `tunnel_certificate_revoked` reports that a CA was revoked, and `tunnel_token_revoked` reports the same for a token. Both need alerts alongside their counterparts. The two token activities apply to connect tokens and setup tokens alike.

**Comment 2: archiving is missing.** Add `tunnel_archived`, which marks a tunnel being archived. The full set is:

```python
ALERT_ON = {
    "tunnel_certificate_added",
    "tunnel_certificate_revoked",
    "tunnel_token_minted",
    "tunnel_token_revoked",
    "tunnel_archived",
}
```

**Comment 3: state the precondition.** An added CA appears in the Compliance API only if that API is turned on. The other record is the tunnel's page in **Organization settings > Tunnels**, at https://claude.ai/admin-settings/tunnels. Anthropic's content delivery network (CDN) delivers both records to the organization.

**Comment 4 (blocking): keep the recurring check.** Alerts shouldn't be the sole means of monitoring. Once setup is done, and then on a schedule, someone collects the fingerprints of the CAs in use, sets them against **Certificates** on the tunnel's page, and follows up on any listed CA that no one can account for. Please remove the claim that the filter replaces this work.